Planning a trade show, Keisha juggles several Cowork tasks in one project: vendor research, a schedule and a budget draft. She starts each by hand and checks them one after another. She asked her administrator whether she could make one request and let Claude split up the work.

In third-party (3P) deployments, Claude Desktop v18.57950.1 (2026-12-08) added the key `projectCoordinatorEnabled` for that. It is off by default. When an administrator sets it to `true`, Cowork projects get a main chat: people ask for what they need, and Claude starts threads that work at the same time and reports back. One caveat applied to computers that had first received 18.57950.0. With the key off, main chats from that version can still be read, but they take no new messages.